**If I paste tickers and weights into Claude with the BlackRock Advisor Center plugin, it creates the portfolio immediately without checking with me, doesn't it?**

It doesn't. The skill involved is `guided-portfolio-builder`, part of the BlackRock Advisor Center plugin in the Claude marketplace. It builds, imports, modifies or clones portfolios only after the advisor confirms two things: the holdings and the write action. Building from tickers or weights is one of the requests the skill is used for, and creating a portfolio from a statement is another. In each case the advisor's confirmation comes before the portfolio is written.